`sandbox.filesystem` is the Claude Code setting that controls which paths sandboxed Bash commands can read and write. Among its sub-keys, `sandbox.filesystem.allowWrite` adds paths those commands can write to, and `sandbox.filesystem.denyWrite` blocks writing to specific paths. `sandbox.filesystem.denyRead` blocks reading from specific paths, while `sandbox.filesystem.ask` lists paths to approve before sandboxed commands use them. Each of these keys can go in any of the four settings files: user, project, local or managed.